**Changing the share of a turn spent reasoning**

Per-turn counts give a baseline: one run of an inventory agent on Claude Opus 5.5 spent 99 of 595 output tokens on thinking for its first question. A developer who wants more or less reasoning than a baseline like that, in a Claude API tool loop with adaptive thinking, changes one setting and compares the resulting output and thinking counts turn by turn. The setting that governs how much Claude thinks is effort.